**Artifacts and the computing environment in the Claude apps**

Code execution and file creation gives Claude a private, sandboxed computing environment in which it writes and runs code, for example Python or JavaScript. Claude uses common code packages there to make documents, spreadsheets and slides. The feature is offered to Free, Pro, Max, Ultra, Team and Enterprise users on the web, Claude Desktop and Claude Mobile.

A person who already relies on artifacts may wonder whether enabling file creation takes them away. It does not. Artifacts, which include HTML or React apps, markdown documents, mermaid diagrams and SVGs, can still be created while file creation is turned on. Someone who wants an Excel workbook one day and a mermaid diagram the next can leave the setting enabled for both.

What changes is how the artifact gets made. Claude now uses the computing environment to create artifacts, so the user experience may look slightly different from the one people are used to. A small difference in appearance is therefore not by itself a sign that something has broken. Users who encounter an issue, or who have feedback on the experience, can send it through the thumbs up/down functionality when chatting with Claude.

Usage of code execution and file creation counts against the same limits that the user's plan already provides. Creating files consumes more of that limit than a normal chat with Claude, so a conversation that produces many files uses up a plan's limit faster than ordinary conversation does.